Old model names are scattered through a fantasy-football commentary bot: in the main client, in tests, in two cron jobs. The solo developer has started hunting them down with search-and-replace and keeps discovering another one.

Claude Code can take over the migration. In a Claude Code session for the project, the developer enters this command:

```text
/claude-api migrate this project to the latest Claude Opus model
```

Claude Code then migrates the project's code to the newer model. The bot calls Claude Models on Google Cloud (Google managed), so two platform conditions deserve a check afterward. Claude Opus 5.6, ID `claude-opus-5-6`, returns a 403 error unless the Google Cloud project has data sharing turned on or zero data retention approved for it. Also, regional endpoints such as `"us-east5"` serve only Claude Sonnet 4.6 and earlier models, so a newer model needs `"global"`, `"us"` or `"eu"` as its region value.